**We edited one rubric at round five of tuning our Claude app. My plan is to apply it only to new runs. Anything wrong with that?**

Yes, the earlier rounds need the new rubric too. After a grader change in the middle of an eval hill-climb, re-grade everything, using each variant's stored outputs. Then quantify the shift: before overwriting, compare old and new grades, count the cases that moved, and check whether the ranking of variants changed. Finally, decide with whoever owns the app whether the existing rounds still stand. If the previous best remains best and its lead over baseline held, continue. If the ranking flipped or the lead collapsed to noise, those rounds were tuned to the wrong signal, and restarting from baseline is the thing to propose.